A solo practitioner has a generic list of negligence elements and is unsure whether it matches what the jury in her court will actually be told.

The `/claim-chart` skill in Anthropic's claude-for-legal repository (Litigation Counsel plugin) has a jurisdiction guardrail for civil charts that addresses this. It treats the element list as only a baseline and tells Claude always to confirm the controlling pattern instruction or statute. The examples it gives are CACI, NYPJI and a federal circuit pattern charge. Formulations differ by place: the skill follows CACI No. 400 for California negligence and PJI 2:10 for New York, which has slightly different language on proximate cause. Whichever authority controls is then stated on the chart's `_elements` sheet, so a reader can see where the elements came from.